**Cap on calls per task**

A cap on calls per task is a stop that application code places on a Claude agent loop. It is a crude tool, meant for loops that never finish, and the model cannot see it. Used alone, it ends the task with no answer. Its partner is the last-call message: on the turn before the cap, the application tells the model that its next call is its last. Claude can then write an answer instead of being cut off mid-work.